**Finding which models a workspace limit covers**

Two workspaces on the Claude API may report different model names in their rate-limit entries, since each list is restricted to the models that its workspace can access. The names include aliases, and they are present only for entries whose `group.type` is `"model_group"`; for any other group type the field is `null`. In a List Workspace Rate Limits response, this list is the `models` field of the WorkspaceRateLimit entry.